**I'm new to remote sessions in Claude Desktop. The card says the session needs my organization's launcher. Am I stuck until IT fixes it?**

Not necessarily. Claude Desktop displays "This session needs your organization's launcher" in an SSH remote session only if a new session can use an AWS or Google sign-in on the host, the machine you connect to over SSH. You can select **New session**, and that session uses the host's sign-in, provided the host has one.

The original session is a separate matter. A launcher started it, or started the session it was made from, so it continues only when the host still names the launcher and `claudeCodeProcessWrapperEnabled` is on.